After her home folder was moved to another volume and replaced with a link, Noor found that Claude Code could no longer save files in folders she had allowed. Her plan was to delete all her `~/` entries and start over.

She should keep them. With Bash sandboxing, which runs Claude's shell commands in a sandbox, commands can't write to allowed `~/` paths when the home directory's path goes through a symlink. The fix is to leave the `~/` allow and deny entries in place and add their real paths beside them.

This shell command prints the home directory's real path, such as `/data/you`:

```bash
cd ~ && /bin/pwd -P
```

Order matters: the deny entries get updated before the allowed paths. If an administrator manages Noor's sandbox settings, she should ask that person to make the changes.